Léo is a junior engineer at an insurance startup, and the product manager, Grace, owns the specification. He has six changes in mind and wonders whether to write them all up and send Grace one large batch for sign-off.

Their project uses SpecSheriff, a Claude marketplace plugin that ties a specification, its tests and its code together. Its spec-review skill covers how to work on the specification with its owners, and it describes a different rhythm from Léo's batch. A node, one unit of the specification, is drafted, shown and approved, "one node at a time." The listing says to use spec-review whenever a node is drafted or changed, among other cases. Following it, Léo drafts the first node, shows it to Grace, gets her approval, and then repeats those steps for each remaining node.